**Q: I have `${CMAKE_SOURCE_DIR}/include` on my include path, which I figured covers all the Zoom Video SDK headers on Linux. So why do I see "helpers/zoom_video_sdk_*.h: No such file"?**

That path alone is not enough. The build-errors guide for the Video SDK on Linux in the Zoom plugin, a partner-built Claude plugin in Anthropic's knowledge-work-plugins repository, says to include both `${CMAKE_SOURCE_DIR}/include` and `${CMAKE_SOURCE_DIR}/include/zoom_video_sdk`. The second path is there for the relative includes that begin with `helpers/`, which are the ones named in your error. Keep the path you have and add the nested SDK folder to `include_directories`:

```cmake
include_directories(
    ${CMAKE_SOURCE_DIR}/include
    ${CMAKE_SOURCE_DIR}/include/zoom_video_sdk  # For helpers/ relative includes
)
```